**`cache_control` markers in payload diffs**

A `cache_control` marker sets a prompt-cache breakpoint on a content block in a Claude API request:

```json
{"type": "text", "text": "<block text>", "cache_control": {"type": "ephemeral"}}
```

In a multi-turn conversation the marker moves to the newest turn on each request, so two adjacent payloads always differ in where it sits. This movement does not invalidate anything, because blocks that carried the marker earlier are still cache hits. Strip every `cache_control` marker from logged payloads before diffing them, and treat only the remaining differences in the overlapping prefix as suspects.